`additionalProperties` must be present and set to `false` on each object in a schema for Claude structured outputs, the API feature that holds responses or tool inputs to a JSON schema. Because the rule covers all objects, a nested object needs the keyword as much as the top level does:

```json
{
  "type": "object",
  "properties": {
    "author": {
      "type": "object",
      "properties": {"name": {"type": "string"}},
      "additionalProperties": false
    }
  },
  "additionalProperties": false
}
```

Setting it to anything other than `false` is not supported.